Claude Mythos Preview supports interleaved thinking, meaning reasoning between tool calls, on the Claude API. That support does not show up on three other platforms: the model is absent from the feature's lists for Claude Models on Google Cloud (Google managed), Microsoft Foundry (hosted on Anthropic) and Microsoft Foundry (hosted on Azure).